Aisha's contract-review tool sends very long prompts, and she wants to know how many seconds the length alone costs. Timing normal replies mixes reading time with writing time.

The Claude Cookbook's latency guide isolates reading on the Claude API by asking for a one-token reply to a prompt nobody has sent before, with no caching. In Python, a timestamp tag makes the system prompt new:

```python
system = f"(length {time.time_ns()})\n\n{MEMO_SYSTEM}\n\n=== PAID CLAIMS ===\n{paid}"
```

`MEMO_SYSTEM` holds the example's instructions and `paid` holds ledger rows that set the length; Aisha swaps in her contract text. The request sets `max_tokens=1`, so its seconds go to reading the prompt plus a fixed overhead, and `message.usage.input_tokens` gives the prompt's size. She runs each prompt length three times and keeps the fastest, which leaves out moments when the service was busy.